**Q: What can Lena by Extuitive actually build on Meta? And what if I have the same creative in several sizes?**

Lena, the Extuitive plugin in the Claude marketplace, can create five kinds of Meta objects according to its listing: campaigns, ad sets, ads, ad creatives and custom audiences. As part of building and launching, it can also search targeting options and estimate reach. For the sizing question, the listing says that multiple aspect ratios of the same creative can be grouped into one ad. So when you have one piece of creative exported in several shapes, Lena can combine those versions in a single ad instead of leaving them as separate ones.